`WorkspaceMember` is the object that the Claude API's Create Workspace Member endpoint returns after adding a user to a Workspace. It has four fields: `type` (the object type), `user_id` (a string), `workspace_id` (a string) and `workspace_role` (the role of the Workspace Member).

```json
{
  "type": "workspace_member",
  "user_id": "user_01WxYzAbCdEfGhJkMnPqRsTu",
  "workspace_id": "wrkspc_01AbCdEfGhJkLmNpQrStUvWx",
  "workspace_role": "workspace_admin"
}
```